**Turning Claude on in one Slack channel with Terraform**

*Q: What does a Terraform block look like for enabling Claude in a Slack channel with custom instructions?*

Use `anthropic_beta_claude_tag_slack_channel` from Anthropic's Terraform provider. It sets the channel up in Claude Tag (beta API, Claude Enterprise only) and manages its settings. Slack's own workspace and channel IDs go in `slack`:

```hcl
resource "anthropic_beta_claude_tag_slack_channel" "incidents" {
  slack = {
    workspace_id = "T01ABCD2EFG"
    channel_id   = "C0123456789"
  }

  settings = {
    enabled = true

    instructions = <<-EOT
      Answer in the thread of the alert or report you're asked about.
      Lead with what's broken and who's affected, then the next step.
    EOT
  }
}
```

Running `terraform apply` turns Claude on there and stores the instructions. For a channel that's already set up, import it or list every setting to keep, because the first apply clears omitted ones.